SuperBooks is bookkeeping software for freelancers and small teams. It has a listing in the Claude marketplace at claude.com/marketplace/plugins/superbooks, where it carries the tagline "Financial OS for small businesses". From that page a user can add SuperBooks to Claude, and the SuperBooks connector then lets Claude work on the user's books from the user's own SuperBooks account.